**SEP-3398 planning dates for later MCP releases**

SEP-3398, a Model Context Protocol (MCP) process proposal accepted 2026-10-14, names the planning start for two specification releases after its transition cycle. Planning for the September 2027 release begins in late January 2027. Planning for the March 2028 release begins in late July 2027. Subsequent cycles follow the full recurring calendar, in which each cycle begins eight calendar months before its target release date.